**`ActionsManager.pruneInstances(maxAge)`**

`pruneInstances` is an optional cleanup method on the TypeScript `ActionsManager` class in the email-agent demo of anthropics/claude-agent-sdk-demos (Actions Specification v2). It deletes stored action instances, the agent-created actions awaiting a click, whose `createdAt` is older than `maxAge` milliseconds. The default is 3600000, one hour. Executing a pruned instance later returns "Action instance not found".

```typescript
pruneInstances(maxAge: number = 3600000) { // 1 hour default
  const now = Date.now();
  for (const [id, instance] of this.instances) {
    const age = now - new Date(instance.createdAt).getTime();
    if (age > maxAge) {
      this.instances.delete(id);
    }
  }
}
```